Two numbers set where a left-button double-click lands in the computer toolset of the Claude Messages API. The first counts pixels from the left edge and the second counts pixels from the top edge, and the array must have exactly two items. Supplying them is optional, because without a `coordinate` field the double-click happens wherever the cursor currently is. The object that defines this behavior is `ComputerDoubleClickInput`. This example targets a point 200 pixels across and 150 pixels down:

```json
{ "coordinate": [200, 150] }
```